Searching a model's details for the word "vision" turned up nothing, so the developer of a secondhand-clothing marketplace nearly concluded that garment photos were out of reach for the listing assistant.

The Claude Models API reports vision under another name, `image_input`. It sits inside the model's `capabilities` object, and the answer is its `supported` flag. In the Python SDK the full path is `m.capabilities.image_input.supported`. Because `capabilities` itself can be `None`, the code confirms that it is present before going deeper:

```python
m = client.models.retrieve("claude-opus-4-8")
if caps := m.capabilities:
    accepts_photos = caps.image_input.supported
else:
    accepts_photos = False
```

The record for Claude Opus 4.8 shows `"image_input": {"supported": true}`, so the marketplace can turn on its photo upload for that model.